Noor's support team keeps its ticket tools on an MCP server, and she wants an agent running on Amazon Bedrock to use them. She expects to paste a web address for the server into the agent definition.

On Amazon Bedrock, Claude Managed Agents (beta) connects to an MCP server through an Amazon Bedrock AgentCore gateway. In the body of `POST /anthropic/v1/agents`, an `mcp_servers` entry has `type: "aws_agentcore_gateway"`, the gateway's ARN in `gateway_arn`, and a unique `name` of 1 to 255 characters.

```json
"mcp_servers": [
  {
    "type": "aws_agentcore_gateway",
    "gateway_arn": "arn:aws:bedrock-agentcore:us-east-1:123456789012:gateway/tickets-ab12cd34ef",
    "name": "tickets"
  }
]
```

An `mcp_toolset` configuration in `tools` must reference that `name`, or the server is rejected. If Noor adds a second server, it needs a gateway of its own, because each server of an agent names a different gateway.